`/_stcore/health` is the Streamlit health endpoint that the `verify` skill in Anthropic's claude-quickstarts computer-use-demo uses as a readiness check. After starting the `cu-verify` container, which maps host port 18501 to container port 8501, the skill runs a shell loop that requests the endpoint with `curl -sf`, discards the output, and sleeps one second between failed attempts.

```sh
until curl -sf localhost:18501/_stcore/health >/dev/null; do sleep 1; done
```